Copying a colleague's AWS snippet gets a hotel concierge-bot developer only partway, because her key lives in Azure Key Vault and she has no ARN to paste. She needs the matching way to point Claude Platform at it.

Registering an Azure key for a customer-managed encryption key (CMEK) uses the same Admin API method with a different `provider_config`. Its `type` is `"azure"`, followed by the vault URI, the key name, and the vault's tenant ID. In the Python SDK:

```python
import anthropic

client = anthropic.Anthropic()

external_key = client.organization.external_keys.create(
    display_name="concierge-bot",
    geo="us",
    provider_config={
        "type": "azure",
        "vault_uri": "https://<your-vault-name>.vault.azure.net/",
        "key_name": "<your-key-name>",
        "tenant_id": "<your-tenant-id>",
    },
)
```

She runs it with an `org:admin` access token in `ANTHROPIC_AUTH_TOKEN` and `ANTHROPIC_API_KEY` unset, then validates and attaches the resulting external key. Claude Enterprise, Claude Platform on AWS, and Claude Models on Google Cloud (Anthropic managed) follow other CMEK steps.